**Ending a sales-assisted Claude Enterprise plan**

How a Claude Enterprise plan gets cancelled depends on whether it is self-serve or sales-assisted. Owners and Primary Owners of a self-serve plan handle it themselves in the billing settings. For a sales-assisted plan, cancellation is something to talk over with Anthropic. An organization in that position should get in touch with its Anthropic Contact or with Anthropic's Sales team.